About 2 minutes for an Excel file, about 1-2 minutes for a simple 2-3 slide PowerPoint presentation, and about 1-2 minutes for a PDF: these were the observed times for creating documents with Claude's Skills feature. For examples that were well scoped, the times held consistently at 1-2 minutes. The figures come from the "Document Generation Times" entry in skills/CLAUDE.md, the Claude Code guide to the Skills Cookbook in the claude-cookbooks repository.